**Side-by-side document comparison needs its tool results intact**

Suppose an agent on the Claude API has read several files through a tool and must compare passages from them next to each other. The work depends on those earlier outputs remaining in view, in full. If they were removed, the agent would have to read the same files again, and it could not recover them quickly enough to keep the comparison going. The feature to turn off for this kind of workload is tool-result clearing, which exists to drop old tool outputs from the context window.